A forward-compatible Inference hooks server (Claude Enterprise only) reads the fields that it knows in each frame, the request body that Anthropic sends for a verdict, and passes over the others. It never rejects a request for unknown fields, unknown `metadata` keys, new `source.application` values, content blocks whose `type` is unrecognized, or messages whose `role` is neither `user` nor `assistant`, which a later revision may introduce. One exception applies to scanning: a tool's arguments in `input` are not protocol fields and must be examined.